Kenji, a graduate student in mathematics, has a proof worked out in rough notes. His advisor wants a properly typeset version, and he has spent an evening fighting a word processor to make the equations line up.

Claude can produce the typeset source for him. File creation, the feature that lets Claude create files directly, includes generating LaTeX files. LaTeX is a file format suited to mathematical writing, and Claude can generate it for mathematical proofs or technical documentation, with proper formatting and equations.

Kenji gives Claude the steps of his proof and names the format: "Write this proof up as a LaTeX file with properly formatted equations." He iterates with Claude until it reads correctly, then clicks Download. An engineer preparing equation-heavy technical documentation can make the same kind of request.